**Who pays when you use Claude in Slack**

A private message to @Claude is charged to the sender's own Claude account. A task handed to @Claude in a channel is charged to the organization, not to the person who tagged it. For example, one teammate can generate an organization charge in a project channel and a personal-account charge in a direct message on the same day. These are the billing rules of Claude Tag, the Slack integration in beta on Team and Enterprise plans.